Seeing the inference provider named under **Settings > Privacy** in Claude Desktop, together with the organization's name in the account menu at the bottom of the sidebar, tells an administrator that onboarding succeeded. Checking for these two signs is the final setup step for the Enterprise Admin Console, through which Anthropic hosts an organization's Claude Desktop 3P configuration.